`client.messages.create` in the Anthropic Python SDK caches a multi-turn chat automatically when it receives `cache_control={"type": "ephemeral"}`. The individual messages stay unmarked:

```python
client = anthropic.Anthropic()

response = client.messages.create(
    model="claude-opus-5-6",
    max_tokens=1024,
    cache_control={"type": "ephemeral"},
    system="You are a helpful assistant that remembers our conversation.",
    messages=[
        {"role": "user", "content": "My name is Alex. I work on machine learning."},
        {"role": "assistant", "content": "Nice to meet you, Alex! How can I help with your ML work today?"},
        {"role": "user", "content": "What did I say I work on?"},
    ],
)
print(response.usage.model_dump_json())
```

The last line prints the response's usage. On Amazon Bedrock (`bedrock-runtime`) the top-level field returns a 400 error, so explicit breakpoints on content blocks are needed there.